**Q: Of tools, MCP servers and vaults, which can still change once a Claude Managed Agents session exists?**

The first two. `sessions.update()` can replace `agent.tools` and `agent.mcp_servers` on an existing session, on the condition that the session is `idle`. The change is a session-local override: that one session gets the new tool list or MCP (Model Context Protocol) server list, and the agent object it was created from isn't touched.

Vaults, which hold the OAuth credentials for MCP servers, are fixed at the start. `vault_ids` is create-only, so `sessions.update()` can't add or swap one. If you expect to add an authenticated MCP server partway through, attach the vault with its credential when you create the session.